**Design review is tomorrow for our Claude-in-Slack automation. What risks should the doc cover?**

Plan for three things with the Claude Tag API, the beta API that Claude Enterprise organizations use to configure Claude Tag (Claude as a teammate in Slack):

1. **Key lifetime.** The organization owns an Enterprise Admin API key, which stays valid after its creator leaves. Don't share it or commit it to source control.
2. **Competing edits.** People can change the same settings in claude.ai or Slack, and the later change wins wherever it originates. Claude Tag read-only mode stops most manual changes.
3. **Permanent removal.** Taking a channel out of Claude Tag deletes its sessions and memory, with no way to undo it.